Containers are starting on a backend engineer's workstation, and he has two questions: how will he know the connection to his private server is healthy, and how does his application then use that server through Claude?

The last two steps of the `/create-docker-mcp-tunnel` command, part of Anthropic's mcp-tunnels plugin, answer them in order. The start-and-verify step brings the container stack up and checks two sets of logs, those of the proxy and those of the tunnel. The proxy is the mcp-proxy container, and the tunnel agent is the cloudflared container.

After that comes the final step, calling it from Claude. The command shows him how to reach the tunneled MCP server from Managed Agents and from the Messages API. The routed server is reachable at `https://<subdomain>.<your-tunnel-domain>/<path>`.